**Do I pass the group's name or something else when retrieving an RBAC Group?**

I'm new to this. Our group is called "Engineering", so I assumed I could put that word in the URL when asking the Claude API for it. What does the endpoint want?

**Answer:** It wants the group's ID rather than its name. Get RBAC Group, a beta organization endpoint of the Claude API for Claude Enterprise organizations only, takes exactly one path parameter: `rbac_group_id`, a string holding the ID of the RBAC Group to retrieve. It goes at the end of the path:

```
GET /v1/organizations/rbac_groups/{rbac_group_id}
```

A sample group named `"Engineering"` has the ID `rbac_group_012rppKaSVsmTo6NqRDXQXNF`, and that ID is the kind of value that belongs in the path.